**Collapsed idle rows in the Claude Code agent panel**

The agent panel of a Claude Code agent team (experimental) collapses rows when more than three teammates are idle at once. Rows beyond the first three merge into one row that counts the collapsed teammates, such as `2 idle agents` when five are idle. Select that row and press Enter to expand it, and press Esc to collapse it again. Working teammates and the teammate you're viewing keep their own rows.